This sample `org_security_control_attestation_updated` activity from the Activity Feed of Anthropic's Compliance API records a Security posture attestation made by a person. The `user_actor` carries `email_address`, `user_id`, `ip_address`, and `user_agent`. The `control` is `directory_sync_enabled`, the `action` is `attested`, and the `status` is `accepted_risk`. Neither a `previous_status` key nor a `review_date` key is present.

```json
{
  "id": "activity_01Hq7ZtYc4Vb2NmKx8RsPd3W",
  "type": "org_security_control_attestation_updated",
  "created_at": "2026-10-20T15:04:00.220114Z",
  "organization_id": "org_01JuY4bkwkH1x4PodBJaWmh2",
  "organization_uuid": "91012d09-e48b-438e-a489-1bebfd8fa6f9",
  "actor": {
    "type": "user_actor",
    "email_address": "priya@example.com",
    "user_id": "user_01WxYzAbCdEfGhJkMnPqRsTu",
    "ip_address": "192.0.2.34",
    "user_agent": "Mozilla/5.0..."
  },
  "control": "directory_sync_enabled",
  "action": "attested",
  "status": "accepted_risk"
}
```